`enabled`, `allowed_domains` and `blocked_domains` are per-tool settings in the agent toolset of Claude Managed Agents (beta). Setting `enabled: false` turns off `web_search` or `web_fetch`. The `allowed_domains` and `blocked_domains` settings restrict a tool that stays on, and each tool is restricted individually. These controls work in both environment types, including environments of `type: "self_hosted"`.